Once the session is joined and media is running, a macOS app built on the Zoom Video SDK has ongoing work: it handles updates about remote participants and media, and it handles the view lifecycle alongside them. These in-session duties form the fifth operational step on the macOS Lifecycle Workflow page of the Zoom plugin, the partner-built Claude plugin in Anthropic's knowledge-work-plugins repository.